**Effort-only system message: when placement rules cover it**

The effort-only `system` message of per-message effort, a Claude API beta on select models, has empty `content` and an `output_config.effort` value. It comes under the placement rules for mid-conversation system messages when its neighbor in `messages` is a `system` message that has content. The rules then bind the pair: the message with content must follow them, and so must the effort-only one.